Pre-registered credentials, the static client ID and any client credentials that a Model Context Protocol (MCP) client has hardcoded or received from a user, are inherently specific to a particular authorization server. Under MCP revision `2026-07-28`, the authorization server indicated by protected resource metadata may at some point no longer match the one the credentials were registered with. In that case the client SHOULD surface an error rather than silently attempting to use mismatched credentials.